# Migration checklist: moving off Claude Opus 4.5 in the Messages API

Two model IDs in the Claude Messages API (`POST /v1/messages`) are deprecated with the same end-of-life date, January 22, 2027: `claude-opus-4-5` and `claude-opus-4-5-20251101`. The recommended replacement is `claude-opus-5-5`. Several request parameters vary by model, so check them along with the ID.

- [ ] **Replace both IDs.** Search code and configuration for the short ID and the dated one, and set `model` to `claude-opus-5-5`.
- [ ] **Confirm the thinking type.** The `thinking` parameter defines `"adaptive"`, where Claude decides when and how much to think, `"enabled"` for manual extended thinking, `"disabled"` and `"between_tools"`. Acceptance of each type is model-specific, so verify that the new model takes the type in use.
- [ ] **Review requests that omit `thinking`.** The behavior of a request without the parameter also depends on the model.
- [ ] **Set `thinking.display` explicitly if the application relies on it.** The field is available with `enabled` and `adaptive`, and its default is model-dependent. Choose `"summarized"` to receive thinking normally. Choose `"omitted"` to have the content redacted while still receiving a signature for multi-turn continuity.
- [ ] **Check fast mode headers.** A request with `speed` set to `"fast"` asks for high output-tokens-per-second inference; the alternative value is `"standard"`. For some models, `"fast"` requires the `fast-mode-2026-02-01` beta header, so find out whether the target model is one of them.

For a model that accepts the adaptive type, an explicit setting looks like this:

```json
{"thinking": {"type": "adaptive", "display": "omitted"}}
```